`pdf/forms.md` holds the form-filling workflow of Anthropic's example PDF Agent Skill, so `SKILL.md` only has to point to it. The first step tells Claude to check whether the PDF has fillable form fields, running this from the directory that contains `forms.md`:

```bash
python scripts/check_fillable_fields <file.pdf>
```

The result decides between the "Fillable fields" and "Non-fillable fields" instructions. The fillable branch continues, from the same directory, with:

```bash
python scripts/extract_form_field_info.py <input.pdf> <fields.json>
```